The Anthropic git proxy for Claude Code self-hosted runners (public beta, Team and Enterprise plans) serves a session only when every one of its repositories is on github.com. One repository on another host, such as GitHub Enterprise Server, is enough for Anthropic to leave the whole session unserved, its github.com repositories included. The runner then logs `the server withheld Anthropic-managed git for this session`, and the session fails to start. Turning `--use-anthropic-git-proxy` off for that environment's runners resolves it.